Dele runs the back end for an online bookshop and already holds accounts with a couple of AI vendors. He wants to add search by meaning over book descriptions, and his first question about any tool is whether it works with the companies he already uses.

The GoodMem plugin in the Claude plugin marketplace, which offers storage, retrieval and semantic search over vector embeddings for AI agents, names its supported providers. They include OpenAI, Cohere, Voyage, Google, Jina, Anthropic and Mistral, for embeddings, language models and rerankers. Embeddings are the vectors used in semantic search, and rerankers reorder the results that a search returns. Dele can compare those seven names with his own accounts, then name the provider and model in a request to Claude, as in the example prompt "Create an embedder using OpenAI text-embedding-3-small".